Before letting a new quoting workflow near his shop's CAD, a manufacturing engineer wants to read the rules for how an estimating model gets built, checked and signed off.

Those rules sit in one file of the `rfq-to-quote` skill, part of Anthropic's Claude for Manufacturing plugin. The skill takes a customer inquiry through to a quote, and it has Claude load `reference/design-step.md` for steps 7 and 8. That file covers four things: the design paths, the build, the integrity check and Gate 3.

The paths are the starting points for the internal model: C2 from a drawing, B from a prior model saved as new, A from text (a rough estimate, labelled ROM, never a firm quote), and C1 from a STEP file. The integrity check runs before and after every CAD step. Gate 3 is the approval point where the estimator confirms or declines the model.